**Claude Files API error codes**

The Claude Files API documents three error codes, each tied to an HTTP status:

```
file_not_downloadable    HTTP 400
storage_quota_exceeded   HTTP 400
file_expired             HTTP 404
```

Two of them, `file_not_downloadable` and `storage_quota_exceeded`, share status 400. The third, `file_expired`, is the only one of the three that comes with status 404.